The KMS permissions for a customer-managed key come on top of everything else an IAM principal holds for Enterprise Frontier Safeguards (beta) setup on Claude Platform on AWS. A customer-managed key is your own encryption key, created in AWS KMS and registered with Anthropic. The principal needs these permissions for the particular key when it attaches that key to a workspace. Attaching is permanent and turns off some features.